Still seeing ES256 in a token's `alg` header after changing an algorithm option in WorkOS, Spring Security, NextAuth.js or `openid-client` is expected in the Sign in with Claude beta. Such an option tells the library or service what to accept and nothing more. To have Anthropic actually sign the app's ID tokens with a different algorithm, there is a single control: the **ID token signing algorithm** switch for the app in the Claude Console.